**I assumed that sending work to Claude in batches gets around rate limits, but I'm seeing slowdowns and some requests expiring. What's going on?**

Batching has rate limits of its own. For Claude's Message Batches API they apply in two places: to the HTTP requests you make to the Batches API, and to the number of requests within a batch that are waiting to be processed.

Separately, processing might be slowed based on current demand and on your own request volume. Batches have 24 hours to complete, so under slower processing you might see more requests expire at that mark. Your symptoms are consistent with that kind of slowdown.